**A mod hook's `.catch` handler in Claude Code**

The `.catch` handler on a mod hook was narrowed in Claude Code 2.1.301, released October 15, 2026. It began running in only two cases: when the hook throws and when the hook times out. Events raised beneath the hook's own calls started skipping that hook, and its `.catch` is not asked about them.